**Briefing: the Netflix webinar on scaling AI agent development**

*What it is.* "Scaling AI Agent Development at Netflix: Production Insights with Claude Sonnet 4.5" is a technical webinar that Anthropic hosts on claude.com. It is listed as on demand. Its subject is the way Netflix scales AI-powered productivity across an organization of more than 3,000 developers.

*Who presents it.* Netflix engineering leaders share the session with Anthropic's Applied AI team. Five speakers are featured. From Anthropic come Matt Bleifer (Product Manager) and Gagan Bhat (Applied AI). Netflix is represented by Eric Wendelin (Engineering Leader), Adam Berry (Staff Engineer) and Zee Waheed (AI Platform Team).

*The central claim about Netflix's strategy.* According to the webinar's description, Netflix's internal AI infrastructure strategy delivers quality context by three means:

1. centralized infrastructure
2. configuration management
3. rigorous evaluation frameworks

*What kind of material it presents.* Anthropic describes the session as one that "goes beyond theory." In Anthropic's account, it shows real implementations at Netflix, the architectural decisions involved, and demonstrated productivity improvements. The model credited with powering that work is Claude Sonnet 4.5. These are Anthropic's characterizations of the session, and the description attaches no figures to the productivity improvements. The one number it gives is the size of the developer population, stated as 3,000+.